Working drafts of brand materials may turn up in shared folders, according to Brand Voice, Tribe AI's plugin for Claude Cowork. To find brand content there, its discover-brand skill suggests looking for files matching "brand" in those folders and for any "style guide" shared with the organization. The storage service this tip concerns is OneDrive, which the plugin covers as part of Microsoft 365.